**Q: I've been clicking around Zoom Marketplace for a while looking for the address my Unity app should call to get its Video SDK token, and I can't spot it anywhere. What am I missing?**

That URL is yours to supply. According to the Video SDK Unity reference in the Zoom Plugin, a partner-built Claude plugin for Zoom integrations, the value comes from your own backend deployment config.

The variable that holds it is `VIDEO_SDK_TOKEN_ENDPOINT`. The reference marks it as required and describes it as the "Unity app token fetch URL", meaning the address from which the Unity app fetches its token. Zoom Marketplace is listed as the place to look for two other variables, `ZOOM_VIDEO_SDK_KEY` and `ZOOM_VIDEO_SDK_SECRET`, both under Video SDK app -> App Credentials.